`updated_at.gte` is a time bound on the Compliance API's List chats endpoint that selects chats updated since a given date. It pairs with `order_by=updated_at`. This cURL request, made with a Claude Enterprise organization's Compliance Access Key, lists chats updated since June 1, 2025, with a `limit` of 100:

```bash
curl -G "https://api.anthropic.com/v1/compliance/apps/chats" \
  -H "x-api-key: $ANTHROPIC_COMPLIANCE_ACCESS_KEY" \
  -H "anthropic-version: 2026-10-21" \
  --data-urlencode "order_by=updated_at" \
  --data-urlencode "updated_at.gte=2025-06-01T00:00:00Z" \
  --data-urlencode "limit=100"
```